Comparing two models for a Claude-powered SQL helper, a developer gets nearly identical scores and wonders whether both runs hit the same model. The runner copies the model name from its config file, so the results cannot answer that.

The `/claude-api build-eval` approach records `model` on each `results.jsonl` row from the response. The runner also asserts it: the attempt fails loudly when the response's `model` differs from the requested one beyond documented alias-to-snapshot resolution. Such a served-model mismatch is logged in the `errors.jsonl` sidecar.

A silently substituted model, through a provider fallback or a capacity reroute, invalidates the comparison. Silent fallback may not appear in response fields at all, so the assertion has a gap. Where the provider exposes usage or billing records, the developer cross-checks the run's aggregate against them.